**If train is drawn randomly, won't the analyzer waste its time reading cases my Claude app already passes?**

It doesn't have to. In eval hill-climbing, the analyzer (the step that reads transcripts and proposes changes) is free to focus on the failures inside the train slice. What matters is how cases get into train: the split is drawn at random, stratified by `tags[0]` (each case's first tag), and never by baseline score. Train needs a handful to a couple dozen failures to show a pattern, and you reach that count by making train big enough. Hand-picking the worst cases means the analyzer sees only pathological ones and tunes for the tail.